**How big can a single request get? Claude Sonnet 4.6, Google managed, several large scanned documents.**

Two ceilings apply, one counted in tokens and one in megabytes. On Claude Models on Google Cloud (Google managed), Claude 4.6 and later models, including Claude Sonnet 4.6, have a 1M-token context window. Claude Mythos Preview has the same window, while other Claude models have 200k tokens.

Separately, Agent Platform limits each request payload to 30 MB. Large documents or many images might bring you to that 30 MB limit before you reach the token limit, so check the payload size of your requests as well as their token count.